MCP (Model Context Protocol), the open-source standard for connecting AI applications to external systems, can give an agent access to a user's Google Calendar and Notion. With those two services connected, the agent acts as a more personalized AI assistant, because it can reach that user's own information in both places.